An Etsy seller who wants help researching keywords, creating listings, working on Etsy SEO (search engine optimization) or managing a shop can find a plugin covering those four tasks in the Claude plugin marketplace on claude.com. That plugin is called MakeBox for Etsy, and Etsy sellers are the audience its marketplace entry names.